A cloud operations lead has Claude agents working on laptops, in containers and against a database. One agent uses a long-lived password that nobody has retired, and he wants tighter control.

Three integrations in the Claude Compliance API program focus on securing agents. Akeyless Security gives Claude agents secretless, just-in-time access to databases, cloud services and SaaS APIs, removing standing credentials and keeping a full audit trail of every action, which addresses the password. Air offers unified posture management, real-time runtime protection and supply-chain governance across endpoint, cloud and SaaS agents from a single control plane. Bay provides real-time visibility and enforcement for Claude across endpoints, containers and browsers.

Each has a setup guide. On Claude Enterprise, only the Primary Owner can enable the Compliance API, after which an access key is created. Claude Platform customers contact their Anthropic sales team.